A market-research agent relies on server tools for long investigations. Some runs come back without a conclusion, and the developer's workaround is to restart the whole task from the original question.

Before restarting, the agent should check `stop_reason`, the Claude Messages API response field that says why Claude stopped generating. The value `pause_turn` means a server-tool loop reached its iteration limit. The way forward is to send the assistant content back so the turn continues. In Python:

```python
if response.stop_reason == "pause_turn":
    messages.append({"role": "assistant", "content": response.content})
    response = client.messages.create(
        model="claude-opus-5-6",
        max_tokens=4096,
        messages=messages,
        tools=tools,
    )
```

This handling covers standard requests. When a request enables Resumable Messages, a beta feature that lets one turn span several requests, the agent follows that feature's own steps for `pause_turn`.